**Self-hosted Agent Proxy and certificate trust**

A self-hosted Agent Proxy adds a trust requirement to a Claude Code self-hosted environment. A runner, the process deployed inside your network to run cloud sessions, also needs to trust the proxy's certificate authorities (CAs) when it sits behind that proxy. Include those CAs when planning which certificates the runner trusts. Self-hosted environments are in public beta on Team and Enterprise plans.